**When do I commit my polling checkpoint?**

*After the last page, or after the transcripts? And what value goes in it?*

After both. A polling run against the Claude Enterprise Compliance API remote session list is complete only when `next_page` has come back `null` and the run's transcripts are fetched. Your initial default-order listing counts as a run.

Store each run's start time, and set the next `updated_at.gte` to about 2 hours before the start of the last completed run. If that run began at 10:00 UTC, use roughly 08:00 UTC.

Avoid checkpointing on the newest `updated_at` you received. That field can lag the activity, by 1 hour or more during a long turn, and one session's time can be stored after a later time from another session.